**Timeline: how Anything's coding agent developed**

Anything is a startup that helps non-technical people create software. Anthropic's case study on the company describes its development in the stages below, without giving calendar dates.

**Before Claude.** The models Anything depended on were prone to outages. The team assembled multi-stage code generation pipelines, in which separate agents produced code that was then manually spliced in. RAG (retrieval-augmented generation) pipelines located relevant code and package documentation. This setup could deliver single-page applications, but a production-quality product with databases, integrations and mobile deployment was an entirely different problem.

**The open question.** Non-technical users needed more than generated code. The agent had to run complex workflows reliably, correct its own errors across long building sessions and maintain quality the whole way. "It was unclear how to go from simple tools to something much deeper," co-founder Marcus Lowe said.

**The turning point.** According to Lowe, the way forward became clear once AI models reached reliable instruction following, parallel tool-calling and consistent tool reliability.

**The evaluation.** Anything tested models in structured evaluations. These measured compliance with user instructions, the ability to build relatively complex applications, performance over many rounds of tool calling and error correction in long conversations, and precision and recall with minimal hallucinations. Lowe said Claude models came out on top, which made them the best fit for the agent architecture; the statement names no specific version.

**The plan at the time of the case study.** Anything was building toward more advanced agents capable of massive parallelization and long-running processes. "We're building toward agents that can work on multiple parts of a product simultaneously," Lowe said. The team expected user-built apps to become increasingly self-improving as agents take on complexity that users previously managed themselves.